A data engineer wants to see the skeleton of a static chart script so she can follow what Claude produces. The graphing skill in the claude-tag-data-viz plugin (anthropics/claude-tag-plugins) gives this pattern for PNG or SVG output through matplotlib, with `/path/to/graphing/scripts` replaced by the skill's real absolute path:

```python
import sys
sys.path.insert(0, "/path/to/graphing/scripts")
import chartkit as ck
import matplotlib.pyplot as plt

c = ck.theme()
fig, ax = plt.subplots(figsize=(10, 5))
# plain matplotlib using c.accent, c.secondary, ck.palette(...)
ck.finish(ax, title="What the chart shows", subtitle="scope or time range",
          source="source: where the data came from, date")
print(ck.save(fig, "out/report", formats=("png", "svg")))
```

`theme` resolves the colors, the middle part is ordinary matplotlib against the data, `finish` adds the title, subtitle and caption, and `save` writes the files.